**The database swap in a self-hosted Claude Managed Agents restore**

Restoring a self-hosted Claude Managed Agents deployment loads the backup into a second PostgreSQL database named `<database>_restored`. The swap is the step that makes that copy live. Nothing in the connection settings has to change, because the restored database takes over the name of the current one. The current database is kept on disk under its old name plus the suffix `_upgraded`.

On Kubernetes, a database administrator connects to the `postgres` database and issues two renames in this order, after the dispatcher, sandbox pods and servers have been stopped:

```sql
ALTER DATABASE <database> RENAME TO <database>_upgraded;
ALTER DATABASE <database>_restored RENAME TO <database>;
```

A rename fails when the database is in use. The `pg_stat_activity` view lists the open connections, which might belong to a connection pooler. Close them and rerun whichever statement failed.

Docker Compose performs the same pair of renames in one command. The container supplies `$POSTGRES_USER` and `$POSTGRES_DB`, so they stay as written:

```bash
docker compose exec -T postgres sh -c 'psql -U "$POSTGRES_USER" -d postgres \
    -c "ALTER DATABASE $POSTGRES_DB RENAME TO ${POSTGRES_DB}_upgraded" \
    -c "ALTER DATABASE ${POSTGRES_DB}_restored RENAME TO $POSTGRES_DB"'
```

The swap ends with `ANALYZE`, which rebuilds the statistics that PostgreSQL uses to plan queries. On Kubernetes, connect to `<database>` as `<role>`, the database and role named in the server's connection string, and run `ANALYZE;`. Warnings about system tables are safe to ignore. The Docker Compose equivalent is:

```bash
docker compose exec -T postgres sh -c 'psql -U "$POSTGRES_USER" -d "$POSTGRES_DB" -c ANALYZE'
```